A commercial bakery's developer is sketching a small command-line tool with three verbs for staff plugins: show, switch and remove. She wonders how many URLs and which permissions the tool needs.

In the Plugins API, which is available to Claude Enterprise organizations only, all three verbs share one path, `/v1/organizations/plugins/{plugin_id}`. The HTTP method selects the operation:

| Verb | Method | Scope | Python SDK |
| --- | --- | --- | --- |
| Show one plugin | `GET` | `read:plugins` | `client.organization.plugins.retrieve(...)` |
| Switch the version members are served | `POST` | `write:plugins` | `client.organization.plugins.update(...)` |
| Remove the plugin | `DELETE` | `write:plugins` | `client.organization.plugins.delete(...)` |

Each call needs an Enterprise Admin API key. A key with `read:plugins` covers the show verb, while the other two need `write:plugins`. The remove verb is permanent, so it cannot serve as a temporary off switch.